**Multi-store sessions: three common patterns**

A multi-store session in Claude Managed Agents attaches several memory stores (beta, up to 8 per session), usually for one of these reasons:

- **Shared reference material:** a read-only store of standards, conventions, or domain knowledge serves many sessions, apart from each session's own read-write store.
- **Product structure:** every end user, team, or project gets its own store, while all of them share a single agent configuration.
- **Lifecycles:** a store outlives any single session, or is archived on its own schedule.